Cases picked because they scored lowest tend to score better the next time through chance alone, an effect called regression to the mean. In an eval for a Claude API application, that luck looks like progress. A second cost comes with it: the hillclimb analyzer, the step that examines train cases to suggest changes, sees nothing except pathological inputs and ends up fixing the tail while missing the wider population. Both problems result from hand-picking the train slice out of the worst-scoring cases.